Three skills in Anthropic's claude-for-manufacturing plugin share responsibility for one elapsed-time measure, divided into two back-to-back windows. In the first, `ncr-writeup` handles detection and containment and `root-cause-capa` handles investigation, between `escape_detected_at` and `determination_made_at`. In the second, `supplier-quote-request` owns the sourcing handoff, between `determination_made_at` and `rfq_issued_at`. End to end, the windows give the time from escape to alternate-source RFQ issued, which is the headline metric of Chain 5.